**Datarails FinanceOS as a Claude Connector**

Claude's plugin marketplace carries a listing for Datarails FinanceOS at claude.com/marketplace/plugins/datarails-financeos. The listing describes it in one line: "Query and analyze your company's consolidated financial data from Datarails FinanceOS." The product is offered as a connector, meaning a link that gives Claude access to data held in Datarails.

The data in question falls into four named kinds: actuals, budgets, forecasts and business metrics. A user reaches this data by asking a question in plain language. According to the listing, the answers are grounded in the company's live finance tables.

The intended users are finance staff. The listing names three groups: FP&A teams (financial planning and analysis), controllers and CFOs (chief financial officers). It says the connector is built for people in these roles "who want their numbers at their fingertips."

One limit defines what the connector does with that data. It is read-only, and the listing states that it "never creates, modifies, or deletes financial data in Datarails." A controller can therefore ask Claude about a budget through the connector, and a CFO can ask about a forecast, but neither can use the connector to change the budget, add a forecast or remove a record in Datarails. The two verbs in the listing's opening line, query and analyze, mark the scope of the work.